Someone who wants to search thousands of expert transcripts without leaving their workflow can look to a plugin in the Claude marketplace that describes itself as built for this. Its listing adds two related uses: exploring insights across industries and reviewing content from the user's own research calls. These capabilities are claimed for GLG, the expert network plugin for Claude.